**Moving from the Claude API to Google Cloud: do I lose any models?**

*First time setting up Claude Models on Google Cloud (Anthropic managed). We rely on adaptive thinking, some of it in Managed Agents. What carries over?*

Nearly everything. On Claude Models on Google Cloud (Anthropic managed), adaptive thinking is available through both the Messages API and Managed Agents. The supported models are Claude Fable 5.2, 5.1 and 5; Claude Mythos 5.2, 5.1 and 5; Claude Opus 5.6, 5.5, 5, 4.8, 4.7 and 4.6; Claude Sonnet 5.6, 5.5, 5 and 4.6; and Claude Haiku 5.5.

Compared with the Claude API list, the one model missing is Claude Mythos Preview. On every model above, adaptive thinking means that Claude determines for each request whether to think and for how long, with no token budget to set.